**Q: I'm new to Anthropic Sandbox Runtime on Windows. My sandboxed test script can't reach the dev server I have running on my own machine. Did I break something?**

Nothing is broken; that is the default. Anthropic Sandbox Runtime (srt) enforces filesystem and network restrictions on processes, and its Windows support is alpha. By default, a sandboxed command on Windows cannot connect to anything on `localhost` except the sandbox's own proxies. That rules out a development server, a database, and even a server that another sandboxed command started. Reaching such servers requires opening loopback with the `network.allowLocalBinding` setting, which is off by default and on Windows must match how the machine was installed.